**Q: What part of an analyst's work at Bridgewater Associates was Claude meant to help with?**

The target was hypothesis testing. Anthropic's September 2023 announcement about Claude on Amazon Bedrock said that Bridgewater Associates, an asset management firm, seeks to uncover the cause-and-effect linkages that drive global markets. To reveal those relationships, its analysts spend significant time understanding and systematically stress testing hypotheses, often in code. In Anthropic's example, an analyst might investigate an economic question involving the Federal Reserve and commodity prices by creating charts and tables to test hypotheses, synthesize findings, and share research. Bridgewater's team was working with Claude on Amazon Bedrock to make that process more efficient and scalable.